**Q: My `PreModelSwitch` handler in the TypeScript Agent SDK works. Can I reuse it unchanged for the event after the switch?**

Almost. The `PostModelSwitch` hook in `@anthropic-ai/claude-agent-sdk` fires after the session's model changes, while `PreModelSwitch` fires before a requested switch takes effect. `PostModelSwitchHookInput` has the same fields as `PreModelSwitchHookInput`, with one difference: `source` can also be `"auto"` or `"resume"`, on top of `"command"`, `"picker"` and `"sdk"`. A `switch` statement written for the three pre-switch values will miss those two. Remember as well that `requested_model` can be `null`.

```typescript
type PostModelSwitchHookInput = BaseHookInput & {
  hook_event_name: "PostModelSwitch";
  from_model: string;
  to_model: string;
  requested_model: string | null;
  source: "command" | "picker" | "sdk" | "auto" | "resume";
  context_tokens: number;
  prompt_cache_warm: boolean;
  cache_ttl: "5m" | "1h";
  estimated_cache_write_usd: number;
  pricing: "configured" | "catalog" | "default";
};
```